**Linux fleet, Claude Desktop. Need a working example: one allowed domain, one preset SSH host.**

With SSH remote sessions turned on, add these keys alongside your other settings in Claude Desktop's Linux configuration file, `/etc/claude-desktop/managed-settings.json`:

```json
{
  "sshHostAllowlist": ["*.dev.example.com"],
  "sshConfigs": [
    {
      "id": "build01",
      "name": "Build server",
      "sshHost": "build01.dev.example.com"
    }
  ]
}
```

`sshHostAllowlist` allows the one domain, and `sshConfigs` adds a connection that users see as **Build server** in the environment picker after they quit and reopen Claude Desktop. Skip this file on devices where users applied the configuration locally: putting `sshConfigs` there makes the app stop reading what they applied, so those devices need the key in Claude Code's managed settings.